Endpoints, parameters, and behavior that work one way today can work differently later in the beta of signing in with Claude. For that reason, the feature might not suit a production system. This status has a name, Beta Service, and it means prerelease software. Anthropic provides it under the Service Specific Terms together with the agreement that you already have with Anthropic, such as the Commercial Terms of Service.